**Get External Key on Google Cloud (Anthropic managed)**

On Google Cloud (Anthropic managed), the beta Get External Key endpoint of the Claude API is served from `claude.googleapis.com`. The URL names the project, uses `locations/global/claudeOrganization/invoke`, and ends with the usual `/v1/organizations/external_keys/{external_key_id}` path. Authentication is a Bearer token produced by `gcloud auth application-default print-access-token`. The call retrieves one CMEK external key config by ID.

```bash
curl https://claude.googleapis.com/v1/projects/$ANTHROPIC_GOOGLE_CLOUD_PROJECT/locations/global/claudeOrganization/invoke/v1/organizations/external_keys/$EXTERNAL_KEY_ID \
    -H 'anthropic-version: 2026-10-21' \
    -H "Authorization: Bearer $(gcloud auth application-default print-access-token)"
```